The brand team at a software company keeps receiving drafts from engineers and sales staff that ignore the house voice. Olumide, who leads the team, emails a tone guide around every quarter, but few colleagues apply it when they write with Claude.

A shared Claude project addresses this. Sharing projects with other members of an organization is available on Claude for Work plans, meaning Team and Enterprise. Olumide's team creates a project, a workspace with its own knowledge base and instructions, and fills it with the voice and tone guidelines. They then share it with colleagues. Because Claude considers project knowledge and instructions in every chat inside the project, anyone at the company who chats there gets help writing like a marketer. Everyone with access benefits from the same context, instructions and accumulated knowledge.